# FAQ: model settings for Claude Code on Agent Platform through a gateway

These answers apply when Claude Code reaches Google Cloud's Agent Platform by way of an LLM gateway, meaning a proxy that your organization operates in front of the provider.

**Do region overrides and model pins still work with a gateway in between?**
Yes. The basic gateway variables handle routing and authentication, and the region overrides and model pins from the Agent Platform setup apply on top of them.

**Our gateway serves one model from a different region. What do I set?**
Leave `CLOUD_ML_REGION` as it is and define the `VERTEX_REGION_CLAUDE_*` variable that matches the model, as in `VERTEX_REGION_CLAUDE_4_6_SONNET=europe-west1`. Repeat this for every model whose region differs. The environment variables reference has the exact names.

**Which variables pin model versions?**
There are three: `ANTHROPIC_DEFAULT_OPUS_MODEL`, `ANTHROPIC_DEFAULT_SONNET_MODEL` and `ANTHROPIC_DEFAULT_HAIKU_MODEL`.

**Does the Haiku pin have a side effect?**
It does. Once `ANTHROPIC_DEFAULT_HAIKU_MODEL` is set, background tasks run on that model too. Session titles are one example of such a task.

**I pinned a model and effort levels aren't available. Why?**
Your installed Claude Code version may not recognize the model ID. On an unrecognized ID, features such as effort levels or extended thinking can remain disabled.

**How do I fix that?**
Tell Claude Code what the model supports. For an Opus pin the variable is `ANTHROPIC_DEFAULT_OPUS_MODEL_SUPPORTED_CAPABILITIES`, and counterparts exist for the Sonnet and Haiku pins.